**Asking Claude Code to handle a merge conflict in VS Code**

After a merge leaves conflicts in your files, the Claude Code extension for VS Code can prepare the request for help. Click the command's button on Source Control's **Merge Changes**, or open the conflicted file and click the button in its **Editor Toolbar**. A request to resolve the conflicts appears in the prompt box. The command is named Resolve Merge Conflicts and is available from extension v2.1.331.